`teammateMode: "iterm2"` is a Claude Code setting that was added in version 2.1.186 (June 22, 2026). The key is `teammateMode` and the value is the string `"iterm2"`. Alongside it, the release added a warning that appears when auto mode cannot find the `it2` CLI.

```
teammateMode: "iterm2"
```